**Rebuilding replies from extracted text**

Older chat code sometimes pulls the visible text out of Claude's response and constructs a fresh assistant message from it for the next call. That drops the thinking blocks and changes the turn's form. When the code moves to a current Claude model, it should reuse the assistant turn precisely as the Claude API delivered it, thinking blocks intact, and place new turns after it without revising what came before. This discipline is called keeping the history append-only.